**Before the next turn I strip trailing newlines and dedupe Claude's thinking titles in my stored history. It's only UI text, so that's fine?**

Clean up a copy for your interface if you like, but leave the blocks that you return to the API alone. Thinking titles are the short status lines that the Messages API streams in beta when `thinking.display` is `"titles"` and the `thinking-display-titles-2026-12-01` header is present. They replace the summary inside a thinking block, and that block still works like any other `thinking` block. Send it back unchanged, following the same rules that apply whenever you return thinking blocks to Claude. Trimming or deduplicating the titles edits the block, so skip that step for the history you send.